Individual memories on Claude Platform on AWS can still be deleted under an AWS IAM policy that denies `aws-external-anthropic:Delete*`, and memory versions can still be redacted through `POST /v1/memory_stores/{id}/memory_versions/{id}/redact`. Likewise, new memories can be added under a policy that denies `aws-external-anthropic:Create*`. The reason is the route mapping: `CreateMemoryStore` and `DeleteMemoryStore` apply to the store itself, while creating, updating, or deleting a memory and redacting a version are authorized by `UpdateMemoryStore`.